To work out how much home is affordable, or what a mortgage would cost each month, a Claude user can turn to a plugin that draws on live rates. Those rates come from Zillow Home Loans. The capability is described in the Claude marketplace on the page for the Zillow plugin, which presents these calculations alongside its search of U.S. homes and rentals.